**The hybrid template + instantiation model**

The hybrid template + instantiation model is how the Claude Agent SDK email-agent demo builds Actions, its one-click chat operations. It has two parts. A template defines a user-specific pattern together with a handler function that does the work. The chat agent then instantiates that template during the conversation, supplying precise parameters. A template for payment reminders to ACME Corp, for example, can be instantiated with the details of one overdue invoice.